The Podfile in the sample project of the Zoom Meeting SDK React Native wrapper package includes two things: React Native integration and the required permissions pods. This observation comes from the iOS setup notes in the partner-built Zoom plugin, a Claude plugin for planning, building and debugging Zoom integrations that is kept in the anthropics/knowledge-work-plugins repository on GitHub. The notes present it as something observed in the package's sample project, and they do not list the individual pods by name.